Owen manages a fleet of Windows laptops at a logistics company. A year ago a predecessor experimented with Claude Code policies in the registry, but Owen has since kept everything in `managed-settings.json` and never looked at the old values. He is about to roll out a Claude Code upgrade.

He should inspect the registry first. Claude Code 2.1.331 (November 23, 2026) changed start-up on Windows when managed settings, the ones an administrator controls, are in the registry, and it advised checking them before upgrading. It gave two reasons:

- A policy under `HKLM` outranks `managed-settings.json`, so a leftover registry policy wins over Owen's file.
- A broken value can stop Claude Code from starting.

Before deploying 2.1.331, Owen should review the managed settings in the registry and fix or remove anything outdated or malformed.